Data visualization in Anthropic's chat app for financial data is done with Recharts, while PDF processing is done with PDF.js. Both libraries are listed in the frontend stack of the Claude Financial Data Analyst quickstart. The remainder of that frontend consists of Next.js 14, React, TailwindCSS and Shadcn/ui components, according to the technology stack in the project's README.